**I'm new to sales tech and keep hearing that language models changed it. What did Apollo actually think they were good for?**

Tyler Phillips, AI Product Lead at the sales engagement company Apollo, named three things. In Anthropic's customer story about Apollo he said: "When LLMs came on the scene, it unlocked three things for us: Improving the underlying data layer for better lead discovery, enabling smarter prospect research, and fundamentally enhancing the quality of sales messaging." LLMs are large language models. In his account, they improved the data Apollo uses to find leads, made research on prospects smarter, and raised the quality of the messages that sales teams send.